**Will I hear about the results of the interview I took?**

*New to all this. I did a research interview in Claude in December 2025 and I'd love to know what came of it. Does Anthropic get back to people? I'm also hoping it doesn't mean a pile of emails.*

You may hear back by email. The tool you used is Anthropic Interviewer, a research survey tool on Claude Free, Pro and Max. For sessions completed in December 2025, Anthropic may send you one follow-up email sharing the published findings from each research interview that you take part in. The count is one findings email per interview. Anthropic says that it may send this email, so receiving it is not guaranteed.